**How REVIEW.md is organized in the Anthropic SDK for Ruby**

The GitHub repository anthropics/anthropic-sdk-ruby, home of the Anthropic SDK for Ruby, keeps its code review instructions in a file named REVIEW.md. The file sorts findings into two kinds of list: items that a reviewer should report as "Important", in addition to functional bugs, and items that a reviewer should leave unreported. First on the Important list is any violation of the repository's `CLAUDE.md`, and the reviewer is told to quote the rule that was broken.

Authorship of the file is split. The generator writes most of it, so a change to those parts belongs in the generator. One part, headed "This repository's own rules", is the place for rules about reviewing the repository's hand-written code.

That part repeats the two-list pattern. Its Important items include a Ruby `case … in` on an event, content block or other API value that has no `else` or catch-all arm letting the value through. The stated reason is that an unmatched value raises `NoMatchingPatternError`. Another item is request rewriting, signing or response decoding for one platform that does not run from that client's `provider_middleware`.

The repository-specific list of things not to report has two entries. A reviewer should not flag `String#downcase` on a header name as sensitive to the locale, and should not flag a `Data.define` or `Struct.new` that is hidden from users by `private_constant` or an `Internal` namespace. The generated part of the file carries an exclusion of its own: what an application can do to its own process, credentials or telemetry is not reported.